**Q: I've used this SDK since the 0.0.x days and never set a system prompt, because it picks up Claude Code's automatically. That still holds in the Claude Agent SDK?**

No, that default changed. In v0.0.x, when it was the Claude Code SDK, a call such as `query({ prompt: "Hello" })` used Claude Code's system prompt without your asking. From Claude Agent SDK v0.1.0, the same call gets a minimal system prompt, in both TypeScript and Python. If your code depended on the earlier behavior, request the `claude_code` preset explicitly through `systemPrompt` in TypeScript or `system_prompt` in Python. In TypeScript the value is `{ type: "preset", preset: "claude_code" }`. You can also supply a custom prompt of your own.